**I'm new to managing our Claude Team account and thought the bill was just the seat price times the number of seats. Could there be anything else on it tied to how much people use Claude?**

There can be, depending on one setting. If usage credits are enabled for your Claude Team plan, the organization's bill may include charges for usage beyond seat limits, meaning usage that goes past what the seats themselves include. Those charges are in addition to what you pay for the seats. When a bill comes in higher than your seat arithmetic predicts, check whether usage credits are enabled. They are a separate thing from the monthly Claude API credits included with Team plans, where the API usage is never charged to your Claude plan.